The office manager at a mid-sized firm in Kraków is preparing an onboarding sheet for new associates, and she needs the exact names of the ready-made task helpers, called skills, that come with the Lawtern plugin for Claude. There are eight, all named in Polish:

- `asystent`, the entry point for general or multi-field requests
- `orzecznictwo`, for case law research
- `podmioty`, for checking parties in registers
- `pytanie-prawne`, for answering legal questions
- `redakcja`, for editing legal texts
- `spory`, for litigation and proceedings before authorities
- `terminy`, for legal calculations such as deadlines and interest
- `umowy`, for contracts

Lawtern is listed in the Claude marketplace and deals with Polish and EU law. At the bottom of the sheet she repeats the listing's statement that its answers are informational and do not constitute legal advice.